**The three retention keys and exemptions in Claude Desktop on 3P**

`chatSessionRetentionDays`, `taskSessionRetentionDays` and `codeSessionRetentionDays` control how long idle chats, tasks and Code sessions last in Claude Desktop on 3P. Each applies only in third-party mode, accepts 1 to 3,650 days, and dates from version 1.52386.0. To exempt people from session deletion, set all three to 3650 in those people's configuration. Before Claude Desktop 19.28495.0 the task key is named `coworkSessionRetentionDays`; later versions read both names.